# Self-test: is the browser use tool the right fit?

Claude's browser use tool operates webpages in a browser that your application runs. For each situation, pick a Claude Platform tool before reading the answer.

**1. Claude must fill in a web form and press its submit button.**
Use the browser use tool. The task never leaves the webpage and it involves acting on the page. Claude can handle the form through the page's structure, which includes elements, forms, tabs, and the accessibility tree, and it can also rely on screenshots with viewport coordinates.

**2. Claude must move between several desktop applications.**
Use the computer use tool. It is meant for tasks that need a whole desktop, and it works only through screenshots and coordinates.

**3. A user supplies a link to an ordinary article and asks for a summary.**
Use the web fetch tool. Reading a page you can point Claude to calls for something lighter than a browser. Web fetch is a server tool, which means the API runs it for you.

**4. A product listing builds its content with JavaScript.**
Use the browser use tool. Pages that construct their content this way are one of the cases it is chosen for.

**5. Claude needs to find sources on a topic.**
Use the web search tool, another server tool that leaves you no browser to operate.

**6. In situation 1, can the application trust the text on the page?**
No. With browser use, Claude is reading and acting on live webpages. Everything a page supplies counts as untrusted input, and an action such as submitting the form can have real effects.